**Ignored, rejected or conditional: how Claude Platform endpoints treat outdated input**

An API can handle input it no longer wants in three ways. It can ignore the input, reject the request, or apply the request only when a condition holds. Changes from July 2026 show all three.

*Ignored input.* The `agent-memory-2026-07-22` beta header, added on July 2, 2026, changed the Claude Managed Agents endpoint that lists the memories in a memory store, `GET /v1/memory_stores/{memory_store_id}/memories`. With the header, `order_by` and `order` were ignored and results came back in a stable order that the server defined. A client that needs its own ordering has to sort the results itself.

*Rejected input.* The same header made `depth` strict: `0`, `1` or no value was accepted, and anything else returned `400`. The `path_prefix` filter had to end with `/`, and it matched whole path segments where it had matched substrings before. Page cursors issued without the header were not valid with it, so paging restarted at the first page. The header replaced `managed-agents-2026-04-01` on memory store endpoints, and a request carrying both returned `400`. The older header was scheduled to adopt the same list behavior on July 22, 2026.

Removal is rejection of the whole request. A July 17, 2026 notice said `/v1/experimental/generate_prompt`, `/v1/experimental/improve_prompt` and `/v1/experimental/templatize_prompt` would retire with the legacy Workbench on August 17, 2026 and return an error afterward.

*Conditional input.* On July 22, 2026, `version` became optional when updating a Managed Agents agent. Supplying it requests optimistic concurrency, in which a version mismatch returns 409. Omitting it applies the update unconditionally. That release also allowed `effort` inside the `model` object at agent creation.